A Claude Fable 5.1 advisor, meaning a second model available for consultation, went nearly unused by Claude Opus 5.5 at `low` effort in Anthropic's Chartography chart-reading tests on Claude Managed Agents. Over 300 tasks, Opus 5.5 consulted it once. The three runs with the advisor configured scored 59, 63 and 63, all below the 70, 68 and 68 that Opus 5.5 scored alone. These measurements date from September 20, 2026, and were taken with server-side fallback off and a safety classifier judging every tool call.